**Environment and Limited access in Claude Tag**

A Claude Tag channel's environment is the compute configuration that the channel's sessions run in. It carries its own network access setting, which starts at the **Limited access** level, and that level covers common package registries. Requests to hosts the environment allows pass with no credential. In an Anthropic-hosted environment, common package registries are therefore usually reachable already, without an admin adding a domain entry (an allowlisted hostname in a bundle) for them.